A 2x productivity gain for engineering and content teams and 80% automation of initial development work on software components are the two numbers that lead one Anthropic customer case study in education. Anthropic attributes both results to the use of Claude on the Claude Platform. The customer they describe is Super Teacher, a small North American company that runs an AI tutoring platform for elementary schools.